**Q: When someone renames a Zoom meeting, the WebSocket message only carries the new title, doesn't it? I assumed the old one is gone from the payload.**

The sample in the partner-built Zoom plugin for Claude shows both. The event is `meeting.updated`, which is triggered when meeting settings are changed, and the plugin's WebSockets event reference illustrates it with a changed topic:

```json
{
  "event": "meeting.updated",
  "payload": {
    "account_id": "abcD3ojkdbjfg",
    "object": {
      "id": 1234567890,
      "topic": "Updated: Weekly Team Sync"
    },
    "old_object": {
      "topic": "Weekly Team Sync"
    }
  }
}
```

Here `payload.object` holds the meeting `id` and the new `topic`. The previous `topic` sits in `payload.old_object`, which is a sibling of `object` and not nested inside it.